Plugins, skills and commands are three features that Anthropic's Claude Cowork deployment guide credits with making Claude "even more customizable and capable." The guide, "Deploying Claude across your organization," names them in its foreword directly after describing how Claude Cowork brings Claude Code's agent capability to the desktop in 2026 for employees who are not developers.